The `indeterminate` reason code in a Claude Managed Agents `auto` evaluation means that the server reached no determination about the tool call. It does not fix the outcome, so read it together with the nested `type`:

```json
{"type": "auto", "evaluated_permission": {"type": "ask", "reason_code": "indeterminate"}}
{"type": "auto", "evaluated_permission": {"type": "deny", "reason_code": "indeterminate"}}
```

The first `evaluation` value belongs to a call that is paused for your approval. The second belongs to a call that was denied and not held for approval.